A team lead at a travel booking company keeps reminding his developers not to let Claude Code open the project's `.env` file. He would like an administrator to set the rule once for the whole group.

The Claude Code Managed Settings API, in beta for Claude Enterprise organizations only, can store a deny rule for one RBAC Group. This curl call uses an organization-level Admin API key with the `write:claude_code_managed_settings` scope:

```bash
curl https://api.anthropic.com/v1/organizations/claude_code/managed_settings/rbac_groups/$RBAC_GROUP_ID \
    -H 'Content-Type: application/json' \
    -H 'anthropic-version: 2026-10-21' \
    -H 'anthropic-beta: ce-claude-code-managed-settings-2026-10-06' \
    -H "Authorization: Bearer $ANTHROPIC_API_KEY" \
    -d '{"settings": {"permissions": {"deny": ["Read(./.env)"]}}}'
```

`$RBAC_GROUP_ID` is the group's ID from the RBAC Groups API, prefixed `rbac_group_`. The `settings` object replaces any stored document, so rules the group already has must be included too. In `organization` mode the write changes no member's settings until the organization switches to `rbac_groups` mode.